Getting the signing secret for an organization webhook endpoint created with the Anthropic Terraform provider takes an API call outside Terraform. After creation, the user calls the following route with the resource's `id` as the endpoint ID, then stores the value that comes back:

```
POST /v1/organizations/webhooks/{webhook_endpoint_id}/regenerate_signing_secret
```

This step is needed because the secret is not among the attributes of `anthropic_beta_organization_webhook`, which means Terraform keeps no copy of it.